Leaf and intermediate certificate pins, meaning client settings that accept only one specific certificate in a server's chain, should be removed from Claude API integrations. The reason is that the TLS certificates for `api.anthropic.com`, `platform.claude.com`, and `claude.ai` are changing to P-384 keys. Most clients need no changes for this switch. Even so, developers should confirm now that their client, or the proxy it connects through, supports P-384.